**Q: I saw "MCP server" on Fastmail's listing in the Claude marketplace. MCP is a proprietary thing that only works with one AI company, right?**

No. Fastmail's listing in the Claude marketplace describes MCP as "an open standard, not tied to any one AI provider, for how AI clients talk to external data and tools." The standard covers the conversation between an AI client, such as Claude, and an outside service that holds data or offers actions. In Fastmail's case the outside service is its MCP server for Fastmail customers and accounts, which Claude can use to act on a user's real mail, calendar, contacts and notes.